**`$NEW` and removing a failed tunnel client**

`$NEW` is the shell variable that holds the second tunnel client's container ID during a Docker Compose connect token switch for a Claude Enterprise MCP tunnel. The switch sets it like this:

```bash
OLD=$(docker compose ps -aq tunnel-client)
docker compose up -d --no-deps --no-recreate --scale tunnel-client=2 tunnel-client
NEW=$(docker compose ps -aq tunnel-client | grep -v "$OLD")
```

If that client fails, stay in the same shell so the variable is still set. Read the cause first, then remove the container:

```bash
docker logs "$NEW"
docker rm -f "$NEW"
```